The header value `compact-2026-01-12` is required on every Claude Messages API request that relies on threshold compaction, the beta that summarizes older context automatically once a token threshold is reached.

```text
compact-2026-01-12
```

Only one API, the Messages API, is listed as needing it. The header works together with the opt-in itself, a `compact_20260112` edit placed in `context_management.edits`. Note the different spelling: the header uses hyphens in its date, while the edit name uses an underscore and an unbroken date.